**How real developer workflows help improve Claude's coding**

Better coding capabilities in Claude for every user, model improvements grounded in how developers actually work, and progress in AI-assisted coding as a field are the three goals that Anthropic pursues with voluntarily shared Claude Code sessions. Eligible organizations that want their sessions to support these goals provide them by enrolling in the Development Partner Program, an optional program that permits Anthropic to use the sessions to improve its services, including model training.